Iterative refinement is Pattern 3 in Anthropic's "The Complete Guide to Building Skills for Claude", meant for cases where output quality improves with iteration. Its key techniques are explicit quality criteria, iterative improvement, validation scripts, and knowing when to stop iterating. The guide's report-generation example has four stages: an initial draft, a quality check that runs the example script `scripts/check_report.py`, a refinement loop, and finalization. The loop reads:

```markdown
### Refinement Loop
1. Address each identified issue
2. Regenerate affected sections
3. Re-validate
4. Repeat until quality threshold met
```